**Adding logic to an Agent SDK agent without spending context**

Context space is limited for a long-running agent, and every tool definition uses some of it. Validation or auditing logic can be added to a Claude Agent SDK agent at no such cost, because one kind of extension runs in the host application's own process, outside the agent's context window. That extension is the hook: a callback triggered at a specific step of the agent loop, for example before a tool executes or after it returns.